`BetaClaudeTagSettings` is the object that holds Claude Tag settings in the beta Claude Tag API. Its null values mean different things depending on whether `include_inherited` is used. Without `include_inherited`, a setting that is null is not set on that settings level, and it is inherited. A null `model` on a Slack channel, for example, shows that the channel itself does not set a model.